`litigation-legal`, a plugin in Anthropic's Claude for Legal repository (anthropics/claude-for-legal), includes three agents for keeping track of matters. Matter Briefing gives a deep briefing on one matter, ready for a call with the general counsel (GC) or outside counsel. Portfolio Status reports risk distribution, upcoming deadlines and stale matters. Outside Counsel Status generates weekly status-request drafts across the active portfolio. Their slash commands are:

```
/litigation-legal:matter-briefing
/litigation-legal:portfolio-status
/litigation-legal:oc-status
```

As with every Claude for Legal plugin, the output is a draft for attorney review.